`claude-office-inflight` is the IndexedDB database of crash-detection records in Claude for M365, with one record for each add-in pane running a tool call. A record holds a random pane ID, the conversation ID, the Office app and version, the start time, the tool's name, the add-in build identifier, and whether extra protection for the scripts Claude runs was on. In Excel, Word, and PowerPoint, it adds the document's path or URL if it had one when the add-in opened. A fixed label replaces the name of a connector's tool or a tool the add-in lacks. Scope is the device profile, not the user.